The `/ip-legal:clearance` skill in Anthropic's claude-for-legal repository covers US circuits beyond the Federal, Second and Ninth by having Claude walk through that circuit's own named multi-factor confusion test. Its examples are *Frisch's Restaurants* in the Sixth Circuit, *Scotch Whisky Association* in the Seventh and *Lapp* in the Third. Claude picks the test based on where the user plans to enforce, taken from the practice profile; the TTAB if the immediate forum is registration; or the primary commercial forum otherwise. The pick is noted in the output.